An infrastructure specialist is uneasy about letting an agent define cloud resources and asks whether anything checks those definitions in Anthropic's Long-Horizon Coding Agent Demo. The demo is the archived re:Invent 2025 repository anthropics/riv2025-long-horizon-coding-agent-demo, where the agent writes an AWS CDK stack for the app that it builds.

One of the demo's three testing layers covers this. According to ONBOARDING.md, the CDK infrastructure tests are Jest tests located in `infrastructure/test/`. They run this command and check the CloudFormation output that it produces:

```bash
cdk synth
```

The specialist should note who writes them: these tests are generated by the agent. The guide also judged infrastructure under-tested in its most recent successful run, issue #22, where 7 of the 54 passing tests were infrastructure tests. To see what is actually asserted about the stack, he reads the Jest files in `infrastructure/test/`.